`zoomAppRoot` is the only required option of `client.init()` in Zoom Meeting SDK Web Component View. Its type is `HTMLElement`, and it serves as the container for the meeting UI. The Component View skill in the partner-built Zoom plugin, part of Anthropic's knowledge-work-plugins repository, obtains the element with `document.getElementById` before passing it in.

```javascript
const meetingSDKElement = document.getElementById('meetingSDKElement');

await client.init({
  zoomAppRoot: meetingSDKElement,
});
```